Three translators at a localization agency asked Claude for help in a private group chat. Now that chat appears in the agency's project tracker among the real channels, and the developer wants a field to filter it out.

No such field exists. In the Claude Tag API (beta; Claude Enterprise organizations only), a Slack group direct message has a Slack ID of the same form as a channel's. Claude's use in one sets it up like a channel: it gets an ID, appears in lists and can be read, as in this Python request:

```python
client = anthropic.Anthropic()

channel = client.beta.organization.claude_tag.slack_channels.retrieve(
    "slch_011CZkZmRt4vNq8sHbYw2KdX"
)
```

Nothing in the response marks it as a group direct message. The API does identify it in the error message of a rejected change, such as an update that sends settings. The tracker can flag the record when that message appears.